# Troubleshooting: data that survives a reset of Claude Desktop on 3P

These entries cover Claude Desktop on third-party (3P) after its application-data directory and `~/Claude/` folder have been deleted.

**A plugin server sign-in still exists on a Mac.**
Find out where the user signed in. Sign-ins made outside **Code** are in the macOS login keychain, which deleting the application-data directory doesn't clear. Having the user disconnect each server ends them, and that belongs before the deletion. The other way to end them is to revoke them at the server's authorization server.

**A sign-in or secret plugin setting from Code is still present.**
Plugin server sign-ins made in Code, along with secret plugin settings entered there, are in Claude Code's own credential store. The reset leaves that store alone, so remove them separately. Claude Code in the terminal relies on the same store.

**An SSH remote session was deleted in the app, but its transcript is still on the server.**
This is expected. Deleting an SSH remote session in the app doesn't delete the transcript on the remote host. Look in the SSH user's home directory there: transcripts are in `~/.claude/projects/`, and attached files are in `~/.claude/uploads/`.

**The remote host was cleaned, yet the SSH transcript is on the device.**
Claude Desktop copies these transcripts to the device. The copies are in folders under the local `~/.claude/projects/` whose names begin with `ssh-`. A transcript is gone only after you delete it both on the remote host and on the device.